A developer at a furniture-assembly app copied a research agent's definition as a starting point. Her agent only walks customers through the company's own instructions and has no use for the internet, so she wants to know which lines to change.

In Claude Managed Agents (beta), those settings sit in the `agent_toolset_20260401` tool entry passed to `ant beta:agents create`. `default_config: {permission_policy: {type: auto}}` sets the default permission policy, and `configs` lists settings for individual tools. A research agent that needs the web has `{name: web_fetch, enabled: true}` and `{name: web_search, enabled: true}`. Any other agent sets both to false:

```sh
ant beta:agents create \
  --name "Assembly Guide" \
  --model '{id: claude-opus-5-6}' \
  --tool '{type: agent_toolset_20260401, default_config: {permission_policy: {type: auto}}, configs: [{name: web_fetch, enabled: false}, {name: web_search, enabled: false}]}'
```